**Briefing: the Product Hunt plugin in the Claude marketplace**

**What it is.** Product Hunt is a plugin listed at claude.com/marketplace/plugins/product-hunt, where the page carries an "Add to Claude" link.

**What the listing says it does.** The summary reads: "Explore over a decade of Product Hunt launches, compare tools using community reviews, and discover startups worth researching. Create and manage your own launches in Claude." The plugin therefore covers both looking through launch history and contributing launches of one's own.

**Who can share through it.** Two kinds of contributor are addressed: people who have built something new and people who have found a tool they think others should know about. Both are invited to share with the Product Hunt community, and they do so by creating and managing launches and hunts without leaving their assistant.

**What it contains.** The plugin's functions are called tools, and the listing names 18 of them:

1. `find_alternatives`
2. `find_investable_startups`
3. `get_categories`
4. `get_launch`
5. `get_launch_context`
6. `get_leaderboard`
7. `get_my_account`
8. `get_product_profile`
9. `get_products`
10. `list_my_launches`
11. `open_launch_editor`
12. `prepare_launch_asset`
13. `search_launches`
14. `semantic_product_search`
15. `start_launch`
16. `submit_feedback`
17. `submit_launch`
18. `update_launch`

Half of these names, nine of the 18, contain the word "launch" or "launches".